**Worked example: asking for a plan before a hiring analysis**

A CEO wants the financial impact of hiring three senior engineers but prefers to review the approach before anything is executed. The Claude Cookbook's chief of staff agent (published September 12, 2025), built with the Claude Agent SDK in Python, handles this with a single extra argument.

**The entry point.** The example packages its agent loop in `chief_of_staff_agent/agent.py` and exposes `send_query()`. A caller controls four things: `prompt`, `continue_conversation`, `permission_mode` and `output_style`. Allowed tools, the working directory, max turns and the system prompt are not arguments; to change them, edit the agent file.

**The call.**

```python
from chief_of_staff_agent.agent import send_query

result, messages = await send_query(
    "/budget-impact hiring 3 senior engineers. Save your insights by updating the 'hiring_decision.md' file in /output_reports or creating a new file there",
    permission_mode="plan",
    output_style="executive",
)
```

`permission_mode="plan"` enables plan mode, in which the agent produces a plan for the user to approve ahead of any action. The notebook ships with that line commented out, so plan mode is off until you uncomment it.

**Which project files the request draws on.** `CLAUDE.md` supplies memory, such as current budgets and runway. Output styles, selected here with `"executive"`, are defined in `.claude/output-styles`. The `/budget-impact` shortcut comes from `.claude/commands`, and the `financial-analyst` subagent that performs delegated analysis comes from `.claude/agents`. Hook scripts, which run automatically around tool calls, are stored in `.claude/hooks` and configured in `.claude/settings.local.json`. The hiring calculation itself is the script `hiring_impact.py`, run with the Bash tool.